**I turned off Claude Sonnet 5 because none of our channels use it. Now Claude's API calls in Slack get blocked. Connected?**

Very likely. In Claude Tag channel sessions and routines, a permission checker reviews each action before Claude takes it, and that checker runs on Claude Sonnet 5, even when no scope's **Model** setting names it. With Claude Sonnet 5 off, the checker blocks actions it would normally allow, API calls among them. The exception is an action named by an auto mode allow rule, which pre-approves actions for a scope's sessions.

On the Enterprise plan, go to the **Models** page at `claude.ai/admin-settings/models` and keep Claude Sonnet 5 turned on under **Model access**.